To keep SOX testing files in order, each year gets ten folders. Scoping and Risk Assessment comes first, and Summary and Conclusions, containing Deficiency Evaluation and Management Assessment, comes last. Between them sit Revenue Cycle, Procure to Pay, Payroll, Financial Close, Treasury, Fixed Assets, IT General Controls and Entity Level Controls. Inside Revenue Cycle are a control matrix, walkthrough documentation, one test workpaper per control, and supporting evidence. This layout by year and control area is suggested by the audit-support skill in Anthropic's finance plugin.